A departing contractor revokes the key he had created for a moving company's inventory-estimate tool. Nobody notices until estimates stop arriving, and the job queue, which resends every failed call a few minutes later, keeps resending the same requests with no success.

Each of those calls to the Claude API returns HTTP 401 with the error type `authentication_error`. The API gives this answer when a key has been revoked, when it has been deleted, and when its format is invalid. A 401 is not retryable: resending a request with the same revoked key changes nothing about the key. The queue should treat 401 as final and alert a person. The repair is a working credential, either a valid key placed in `ANTHROPIC_API_KEY`, or `ant auth login` combined with an SDK client whose constructor is left empty.